No SDK is installed on the low-code automation tool that a print shop uses; it can only send web requests to URLs. The shop's developer wants it to manage the saved job notes of a Claude Managed Agents quoting assistant.

Those notes live in a memory store, a collection of text files (memories) that persists across sessions. Its raw HTTP API is rooted at `/v1/memory_stores` and includes:

```
POST   /v1/memory_stores
POST   /v1/memory_stores/{memory_store_id}/archive
GET    /v1/memory_stores/{memory_store_id}/memories
POST   /v1/memory_stores/{memory_store_id}/memories/{memory_id}
GET    /v1/memory_stores/{memory_store_id}/memory_versions
```

From a terminal, the CLI counterpart is `ant beta:memory-stores ...`.

Memory stores are in public beta under the `agent-memory-2026-07-22` beta header. Sending `managed-agents-2026-04-01` alongside it on a memory store request returns a 400. The archive route deserves care, because an archived store cannot be unarchived.